**Got my batch verdicts from Claude. Can you show a loop that prints each offending comment with its categories and reason?**

Iterate over the `"violations"` array. In this Python code, `batch_moderate_messages` is a function that sends all of `user_comments` and `unsafe_categories` in one Claude API call and returns the parsed JSON reply:

```python
response_obj = batch_moderate_messages(user_comments, unsafe_categories)

for violation in response_obj["violations"]:
    print(f"""Comment: {user_comments[violation["id"]]}
Violated Categories: {", ".join(violation["categories"])}
Explanation: {violation["explanation"]}
""")
```

`user_comments[violation["id"]]` retrieves the original text, because the `id` is the comment's position in the batch. `", ".join(violation["categories"])` turns the category list into one line, and `violation["explanation"]` holds the reason Claude gave.